A failed or timed-out check on the latest commit is what triggers an unprompted fix attempt on a pull request from a bot listed in `.claude/skills/steward/SKILL.md`. Timing matters: the failure or timeout counts only inside a 24-hour window that follows an open, a reopen, a move to ready for review, or a push. With the repository's **Steward** option at **On** or **On (including drafts)**, and apart from exceptions like `github-actions[bot]` pull requests, this is the automatic start rule for Claude's PR Steward.